`file_sha256` on the Compliance API's `claude_file_imported` activity holds the SHA-256 digest, in lowercase hex, of a file that Claude downloaded from a connector (MCP server). The field is optional and is null in three situations: the file was downloaded in parts, the download didn't finish, or the organization has a customer-managed key.